**Fine-grained tool streaming**

Fine-grained tool streaming is a Claude API feature that streams each tool's input as it is written. It goes a step beyond starting a tool once its full call has streamed in, since the application sees the input while it is still being produced. One caveat applies: the input may not be valid JSON until it is complete.